An engineering manager wants to know whether the Claude sessions her team shares with each other ever get opened, and how many are later withdrawn. So far she has been asking around in standup and tallying answers by hand.

The Compliance API's activity feed, `GET /v1/compliance/activities`, logs three session share events. `session_share_created` marks a share being made, `session_share_accessed` marks it being accessed, and `session_share_revoked` marks it being revoked. She can request all three together:

```
GET /v1/compliance/activities?activity_types[]=session_share_created&activity_types[]=session_share_accessed&activity_types[]=session_share_revoked
```

Each of the three types has a `share_id` string, which lets her group the events that belong to one share. That field is optional and nullable, so her script must handle records where it is missing or `null`. The `activity_types[]` filter cannot be combined with `exclude_activity_types[]`.